The Claude for Healthcare fraud-detection skill, part of Anthropic's anthropics/healthcare repository, is organized as a three-stage pipeline that reads claims from a database file named `corpus.duckdb`. Stage one, Detect, runs deterministic detectors. Stage two, Adjudicate, applies an LLM judge to findings one at a time. Stage three, Synthesize, writes provider narratives and surfaces novel leads. The pipeline ends by producing a dashboard, referral packets and xlsx files for human investigators.